Protecting the secret that authenticates Claude API calls involves four measures. To hold the Developer API key, use a secrets manager. To keep it from staying the same indefinitely, rotate it on a schedule. To cap the time a leaked copy remains usable, pick an expiration at the moment you create the key. To restrict the places from which a leaked copy works, turn on the beta feature called IP allowlisting.